**Telling a blocked task from a dead thread**

When work requested from @Claude in Slack runs into an obstacle, the usual sign is a message: Claude replies in the thread to report the problem. That makes the length of any silence worth watching. If nothing has appeared long after the job ought to have finished, stop assuming that work is under way. In Claude Tag, a thread in that state should be handled as a stuck session.